A team that wants to pay for Claude through AWS billing and authenticate with IAM can call native AWS endpoints while Anthropic manages the infrastructure behind them. Those endpoints expose tool use, code execution, Agent Skills, Claude Managed Agents, the Message Batches API, the Files API, and the full Messages API. The product that provides this arrangement, available since its May 11, 2026 launch, is named Claude Platform on AWS.